Overnight, a news digest job begins failing on every call, although its code hasn't changed. The developer opens the logs and finds the same text on each Claude API response:

```text
Your credit balance is too low to access the Anthropic API. Please go to Plans & Billing to upgrade or purchase credits.
```

This is what requests return when an organization's credit balance is exhausted. His Claude Console organization was running on the monthly API credits included with his Claude Max plan, had no purchased credits, and has spent everything. Requests stay stopped until the next monthly credits arrive. To get the digest running earlier, he goes to the Console Billing page (`platform.claude.com/spending/billing`) and purchases credits or turns on auto-reload. The same applies to organizations linked to Ultra and Team plans.